**Phase 5 of `/feature-dev`: the approval gate**

Phase 5, named Implementation, is the step of the `/feature-dev` workflow in which the feature gets built. The workflow belongs to Anthropic's Feature Development Plugin (feature-dev), kept in the claude-plugins-official repository on GitHub. Before any implementation begins, Phase 5 waits for the user's explicit approval. The plugin's README states the rule twice: the phase "Waits for explicit approval" before starting, and "Implementation only starts after you approve."